Finding code in the merchant agent's Messages API runtime in Anthropic's `commerce-agents` repository depends on which job is of interest. The loop that powers the `run_analysis` tool is `AnalysisRunner`, kept next to `build_analysis_delegate` in `analysis.py`. Streaming a turn and updating memory are the methods `stream_turn` and `update_memory` of `MerchantAgent`, which `orchestrator.py` defines together with the constructor. For a host application that wraps the runtime, a reader can open `examples/demo_common/merchant.py`, since all four example APIs are such hosts. Those two modules make up the package `merchant_agent_runtime`.